A founder has built a trip-planning assistant on top of a language model. Some conversations go wrong partway through, and she cannot see what was sent to the model or where her agent broke down. Her team already uses Honeycomb for its other services.

The skill that fits is `otel-genai-instrumentation`, part of the Honeycomb plugin in the Claude plugin marketplace. It covers instrumenting GenAI/LLM applications with OpenTelemetry for Honeycomb, and its listing names two topics close to her problem: content capture and agent failure detection.

She can bring the skill in by wording her request like one of its trigger phrases, which include "instrument my GenAI app" and "add tracing to LLM calls". The plugin keeps this separate from `otel-instrumentation`, its skill for general OpenTelemetry SDK setup and custom instrumentation.